One Claude API response can, by default, contain several tool calls at once. An application that wants to handle no more than one call per response can cap the number by adding a flag to whichever `tool_choice` value the request already uses. The flag is `"disable_parallel_tool_use": true`. Starting from the default type `auto`, where Claude decides whether to call a tool, the capped setting reads:

```json
{"type": "auto", "disable_parallel_tool_use": true}
```